**Q: I upgraded the `Anthropic` package in our C# app and now it throws `AnthropicException` the moment I build a client. No request has been sent yet. What's going on?**

Look at the other libraries in your app. Version 13.11.0 (2026-11-19) of the Anthropic C# SDK added a check that runs when you build a client. It throws `AnthropicException` if the app contains a library that was compiled against a different major version of the `Anthropic` package. The reason for failing early is that such a library can misbehave without raising any error of its own.

There are two fixes. Upgrade the library that depends on `Anthropic`, or rebuild it so that its major version of `Anthropic` matches the one your app uses.